The API key rule in the CLAUDE.md of Claude Cookbooks (anthropics/claude-cookbooks) has two parts. The first is a prohibition: `.env` files are never committed. The second describes how code gets at a key, which is to call `dotenv.load_dotenv()` first and then access the key through either `os.environ` or `os.getenv()`.